On a Linux workstation shared by a lab, Emeka asked Claude Code to save a dataset from the web into the project folder. His labmate, logged in under another account, could not open the file, and they assumed the download was corrupt.

The file's permissions are the likelier reason. Claude Code 2.1.347 (December 14, 2026) changed the files that Claude saves from connectors and the web when you're signed in to Claude. On macOS and Linux, only you can read them. On macOS and Windows, the files are marked as downloaded.

Emeka was signed in to Claude, so the saved file is readable by his account alone, and he has to share it himself for his labmate to use it. A Mac user gets both effects, while on Linux the change is the restricted reading and on Windows the downloaded mark.